An engineer on a warehouse inventory tool saves two files in a `config/` folder: `staging-environment.yaml` and `vault.yaml`. Neither has a top-level `type:`. He syncs the folder to Claude Managed Agents, and neither file appears in the plan.

The cause is how `ant apply` (Anthropic CLI, `ant` 2.18.0 or later) recognizes resources by filename. The kind of resource has to lead the name. `agent.md` and `environment_staging.yaml` are recognized, while `staging-environment.yaml` is not. Renaming his first file to `environment_staging.yaml` fixes it.

Vaults, the containers that hold credentials, follow a stricter rule: a filename never makes a vault. A vault file that sits outside `vaults/` needs `type: vault` in it, so the second file should read:

```yaml
# config/vault.yaml
type: vault
display_name: Inventory team
```

Placing the file directly in `vaults/` also gets it recognized.